Hikers ask a trail-conditions app whether a mountain pass is open, and Claude checks the web. On multi-day routes, the reply sometimes arrives with the research unfinished.

Web search is a server tool: the Claude Messages API runs it in a server-side sampling loop. A `stop_reason` of `pause_turn` means that loop used up its iterations, 10 per request by default. Add the paused content to `messages` unmodified, put no user message after it, and resend with the same `tools`. In Python:

```python
if response.stop_reason == "pause_turn":
    messages.append({"role": "assistant", "content": response.content})
    response = client.messages.create(
        model="claude-opus-5-6",
        max_tokens=4096,
        messages=messages,
        tools=[{"type": "web_search_20250305", "name": "web_search"}],
    )
```

When the paused response includes a `container`, send its ID back too, through the `container` parameter, so the turn keeps its files. A request that enables Resumable Messages (beta) continues with its resumption token instead.